Twenty graduate students share one Linux cluster login node and reach it from Claude Desktop over SSH. The lab's administrator has been emailing everyone a document of job-submission instructions for Claude and asking them to save it on their laptops.

Skills placed on the host replace that routine. To give every user of a Linux host the same skills in Claude Desktop SSH remote sessions, the administrator puts each skill on the host, not on devices, at this path:

```
/etc/claude-code/.claude/skills/<skill-name>/SKILL.md
```

A skill named `submit-jobs`, for example, goes here:

```
/etc/claude-code/.claude/skills/submit-jobs/SKILL.md
```

Each additional skill gets its own `<skill-name>` directory containing a `SKILL.md` file. The Claude Code engine runs on the host in these sessions, and the one copy there serves every user of that machine. This path applies to Linux hosts.